**`initialPrompt` in a Claude Agent SDK `AgentDefinition`**

`initialPrompt` is an optional string on an agent definition. Its effect depends on the role the agent plays. If the agent runs as the main thread agent, the text is submitted automatically as the first user turn. If the same agent is invoked as a subagent, meaning a separate instance spawned by the main agent, the field is ignored.

```typescript
"code-reviewer": {
  description: "Reviews code for quality.",
  prompt: "You are a code review specialist.",
  initialPrompt: "Review the authentication module for security issues"
}
```